Amara rolls her mouse wheel again and again inside the VS Code integrated terminal, and the conversation with Claude barely creeps. Her teammate in Ghostty covers the same distance easily, which makes her suspect a bug.

The gap comes from the terminals. In Claude Code's fullscreen rendering, a research-preview mode where the app scrolls the conversation itself, the speed depends on the wheel events the terminal sends. The VS Code integrated terminal sends exactly one event per physical notch, with no multiplier. Ghostty, and iTerm2 with faster scrolling enabled, already amplify wheel events. Claude Code can't detect which kind it is running in.

Amara therefore raises the speed herself with the environment variable that multiplies the base scroll distance:

```bash
export CLAUDE_CODE_SCROLL_SPEED=3
```

She could also run `/scroll-speed` to adjust the value interactively.